Work done with Cowork's features inside claude.ai chat is mostly not counted as `chat` or as `cowork` in Claude Enterprise analytics. That combined experience is called Chat and Cowork unified, and the Claude Enterprise Analytics API gives it a product value of its own, `chat_cowork_unified`. To read it from user activity records or from skill, connector, and plugin usage, look in `chat_cowork_unified_metrics`. A parser has to allow for those fields being absent, because they are omitted on deployments where the experience is not offered.